Half of the standard $8 input and $40 output rate, or $4 USD per million input tokens and $20 USD per million output tokens, is what batch processing costs on Claude Fable 5.2 and Claude Mythos 5.2. Double the standard rate, $16 USD per million input tokens and $80 USD per million output tokens, is the price of fast mode on the same two models.